**Oral exam: model answers on threads, advisors and the shared cap**

The subject is session budgets in Claude Managed Agents (beta), where the platform stops issuing new model requests once a session's spend at public list rates reaches a set amount.

**Examiner:** A multiagent session consults an advisor often. Where does that cost go?

**Candidate:** Into the session's one budget, alongside the threads' consumption. The consultations are priced at the advisor model's rates.

**Examiner:** Does that restrict the choice of advisor?

**Candidate:** It does for budgeted sessions. If the advisor in the agent's multiagent configuration uses a model with no public list price, creating the session with a budget fails with a 400 error.

**Examiner:** The cap is reached. Do all threads stop at the same instant?

**Candidate:** No, they pause independently. I could observe thread A paused at `budget_reached` while thread B completes a request that was already in flight.

**Examiner:** Thread A is paused at `budget_reached`, and thread B is waiting on `requires_action`. What does the session report?

**Candidate:** `requires_action`. A pending ask outranks the cap at the session level, so a client that watches only for `budget_reached` there would not see it.

**Examiner:** Is there any point in answering thread B when the money has run out?

**Candidate:** Yes, the request still needs its answer. Answering is a settle event, one that closes out work already underway, such as `user.tool_confirmation` or `user.custom_tool_result`. The budget does not block those. The result is recorded, and no new model request is triggered until the budget is changed or removed.